**Beta Messages methods and `resumption` in the Claude SDK**

The beta Messages methods of the Claude SDK are the ones that accept `resumption`, the parameter for Resumable Messages (beta header `resumption-2026-10-08`). What the SDK's helpers do with a paused turn depends on automatic resuming. When it is in use, both the tool runner and the thread helper resume the turn for you. When it isn't, a tool runner stops at `max_tokens` or at the server timeout.